**Saving the lab server as a reusable starting point**

Dr. Adeyemi runs simulations on a lab machine she reaches over SSH, and she wants to return to the same remote folder without setting it up daily. In the Code tab of Claude Desktop, which hosts Claude Code, she creates a saved environment, a selector entry that records where Claude runs.

1. Open the environment selector and select **New environment** at the bottom of its menu. If the prompt box is in the middle of the window, the option is instead in the folder menu's **Environments** submenu.
2. In the **Runs on** dropdown, select **Your computer**, **SSH**, or **Cloud**. If the dialog shows tabs, they are **Local**, **SSH**, and **Cloud**.
3. For SSH, her case, choose a connection and a folder on the remote machine.
4. Select **Create environment** or **Add environment**.

Saved local and SSH environments are part of Desktop's current layout.